**`EventDeltas` (Go SDK, Claude Managed Agents, beta)**

`EventDeltas` is set when opening a Managed Agents session's event stream, and it turns on live previews, meaning incremental pieces of an event's content called deltas. Its type is `[]anthropic.BetaManagedAgentsDeltaType`. Listing `"agent.message"` requests previews of the agent's messages, which the Go SDK can assemble into the text so far.

```go
stream := client.Beta.Sessions.Events.StreamEvents(ctx, session.ID, anthropic.BetaSessionEventStreamParams{
    EventDeltas: []anthropic.BetaManagedAgentsDeltaType{"agent.message"},
})
defer stream.Close()
```